**Q: We label our infrastructure by environment and team. Is there a way to put similar labels on a Claude API Workspace, maybe with a key like `anthropic_env`?**

Labels are supported, but that particular key isn't. The Update Workspace endpoint (`POST /v1/organizations/workspaces/{workspace_id}`) has an optional `tags` body parameter for user-defined key-value pairs, where keys and values are strings. It also accepts `null`. Tag keys may not begin with `anthropic`, which rules out `anthropic_env`; plain `env` works as a replacement.

```json
{
  "tags": {
    "env": "prod",
    "team": "platform"
  }
}
```

Since values are strings, write a numeric label in quotes, such as `"42"`.